Hana, a freelance developer, asked Claude Code for a project proposal and received a link to an online document. Her client wants a Word file attached to an email. She also wonders whether her README requests will now turn into links.

The link appeared because her session has the `claude.ai Claude Docs` connector connected, and Claude Code sends documents meant for other people to Claude Docs. To get a file for something Claude would otherwise put there, she names the format in her request:

```text
Write the proposal as a .docx file.
```

Asking for a Markdown file in the repository works the same way. Her README needs no special wording, because a document that belongs in the codebase stays a file even while the connector is connected.